The `ListAutoPaging` method on `client.Beta.Agents.Versions` gives Go SDK code an auto-paging iterator over every version of one Claude Managed Agents agent (beta). Its arguments are a context, the agent ID and `anthropic.BetaAgentVersionListParams{}`. `iter.Next()` drives the loop, `iter.Current()` returns the version at the current position, and `iter.Err()` is checked once the loop has ended.

```go
iter := client.Beta.Agents.Versions.ListAutoPaging(ctx, agent.ID, anthropic.BetaAgentVersionListParams{})
for iter.Next() {
    version := iter.Current()
    fmt.Println(version.Version)
}
if err := iter.Err(); err != nil {
    panic(err)
}
```